A spreadsheet for a plant-care advice app on the Claude API has a row for "number of test questions" and nothing about how often each question will be run. The plan is to fix the question count now and think about repeats later if the scores look jumpy.

Both numbers belong in the same decision. In an eval, cases and reps (repeated runs of each case) are two knobs on the same dial for reducing noise, so they should be budgeted together when the case set is sized, not afterwards.

The pass-rate estimate shows why: the noise floor is roughly `1/sqrt(n·R)`, with n cases and R reps multiplied together. Running 25 cases × 2 reps gives about ±14 points, while 100 cases × 2 reps gives about ±7. The team should choose n and R as a pair that resolves the smallest gain it would ship on.